MCP integrations are what Brendan MacLean of the University of Washington's MacCoss Lab recommends building wherever Claude needs access to real data. His examples for developers on legacy codebases are test results, exception reports and support threads. In his own Skyline project, Claude wrote an MCP server in Python that draws on three relational data streams on a LabKey Server, team email, and code with release tags on GitHub, making possible a daily summary of test failures, exceptions and open support threads.